**`CLAUDE_RUNNER_SESSION_ID` as a workload name**

`CLAUDE_RUNNER_SESSION_ID` repeats on every spawn request for a session, so a Claude Code `spawn-runner` hook that names or deduplicates workloads by it can strand re-opened sessions:

```bash
name="runner-${CLAUDE_RUNNER_SESSION_ID}"
```

A session is re-opened when its user messages it after the runner exited. The new request has a new order ID but yields the same name. If the first workload was never removed, no workload is created, no runner starts, and later requests end identically. The session stays **Queued**, shows **Failed**, or times out the hook. Self-hosted environments are in public beta on Team and Enterprise plans.